**Predict the outcome: a lab on tool permissions in Claude Managed Agents**

Read this agent definition, predict each result, then check the answer.

```json
{
  "name": "Ops Agent",
  "model": "claude-opus-5-6",
  "tools": [{
    "type": "agent_toolset_20260401",
    "default_config": { "permission_policy": { "type": "auto" } },
    "configs": [
      { "name": "bash", "permission_policy": { "type": "always_ask" } },
      { "name": "web_fetch", "enabled": false },
      { "name": "web_search", "enabled": false }
    ]
  }]
}
```

**1. The agent issues a `bash` call.** It waits for approval, because the `configs` entry overrides the toolset default with `always_ask`.

**2. The job would benefit from a web search.** Neither `web_search` nor `web_fetch` is available; both are turned off.

**3. The agent calls `write`.** The definition alone cannot tell you the result. The remaining built-in tools use `auto`, so the server evaluates the call. It runs if determined safe, is denied if evaluated as high-risk, or pauses for a `user.tool_confirmation` event if there is no determination.

**4. An earlier `write` ran. Will the next one?** Not necessarily. The evaluation weighs the specific input and the session's content so far, so two calls to one tool can be treated differently.

**5. Will a person see a safe `edit` first?** No. It runs before anyone sees it, which is why `auto` cannot serve as a human checkpoint.

**6. You deny a `bash` call, and separately the server denies a `write`. What does the agent receive?** For your `"result": "deny"`, an optional `deny_message` such as "Read .env.example instead" arrives as the rejected tool result. For the server's high-risk denial, the agent gets an error result of the form `Permission to use {tool_name} has been denied.` with `is_error: true`.